An in-house lawyer gets his new contract review spreadsheet and forwards the link to a colleague, who reports that she can't open it. He wonders whether something went wrong.

Nothing did. The tabular-review skill in the corporate-legal plugin of Anthropic's claude-for-legal repository treats the review grid as attorney work product, per the plugin's practice profile. Its Google Sheets spec therefore instructs Claude to create the spreadsheet with restricted sharing, owner only, and to tell the user to share it deliberately. It explicitly says not to default to "anyone with the link." To give his colleague access, he makes that choice himself and shares the spreadsheet with her, rather than relying on the link being open.